"We run on AWS" is not enough information to pick the model ID for Claude Opus 5.6, because two AWS offerings carry the model and they label it differently. The deciding question is which offering receives the request. If it is Amazon Bedrock (bedrock-runtime), the ID is `global.anthropic.claude-opus-5-6`. If it is Claude Platform on AWS, the ID is the shorter `claude-opus-5-6`.